**Reviewing a colleague's vault setup: why did they turn body substitution off?**

*It seems harmless to let the secret fill in anywhere in the request.*

They chose the narrower configuration. In Claude Managed Agents (beta), an `environment_variable` vault credential replaces a placeholder with the real secret on outbound requests, and `injection_location` picks whether that happens in headers, the body, or both. Request payloads are often assembled from content the agent is working with, which makes the body the broader exposure surface. Most services read an API key from a request header anyway, so creating the credential with `"injection_location": {"header": true}` limits substitution to header values for that credential. The body needs to be enabled only when the client really sends the secret there, as a form-encoded token request does.